Whether a Go module gets full proxy and checksum service in a `limited` Claude Managed Agents (beta) sandbox depends on where the module is hosted. Most modules on `k8s.io`, `github.com`, `golang.org` and similar well-known public hosts are fully served by `sum.golang.org` and `proxy.golang.org`. A developer cannot extend that set of module hosts, since Anthropic keeps the list. Nor can a developer widen the request types: Go's services and sites, including `proxy.golang.org`, `go.dev` and `goproxy.io`, accept just some `HEAD` and `GET` requests. In both cases the field that fails to change anything is `allowed_hosts`.